# Worked example: reading a `scroll` call from the Claude computer toolset

In the Claude beta Messages API, the computer toolset's `scroll` action appears as a `BetaComputerScrollToolUseBlock`. Here is one such block, with an illustrative `id` and illustrative values:

```json
{
  "type": "tool_use",
  "id": "call_1",
  "name": "scroll",
  "toolset_name": "computer",
  "input": {
    "scroll_direction": "down",
    "scroll_amount": 3,
    "coordinate": [640, 400],
    "text": "shift"
  }
}
```

**The outer fields.** This wrapper is the one that other computer toolset blocks use too. `type` is `"tool_use"`, `toolset_name` is `"computer"`, and `name` gives the action. The `id` satisfies `^[a-zA-Z0-9_-]+$` because it contains only letters, an underscore and a digit. An optional `caller` field is absent here.

**The required inputs.** The `input` object is a `BetaComputerScrollInput`. Its `scroll_amount` of 3 means three "clicks" of the scroll wheel. Its `scroll_direction` is a `BetaComputerScrollDirection`, so the value must be `"up"`, `"down"`, `"left"` or `"right"`.

**The optional inputs.** Both `coordinate` and `text` can be left out or set to null. The coordinate is an array of exactly two numbers, so `[640, 400]` is 640 pixels from the left edge and 400 pixels from the top edge. The `text` value names a key combination held down during the scroll; the documented examples are "ctrl", "shift" and "ctrl+shift".

**Without a coordinate.** If `coordinate` is omitted, the scroll happens at the current cursor position. The action's description also carries a warning: "Do NOT use PageUp/PageDown to scroll."